**Q: Once `client.beta().agents().create(...)` returns in Java, which values should I hang on to? I've been treating my Claude Managed Agents agent as a throwaway.**

Keep it. An agent is a reusable, versioned object, and the result of the create call exposes both of its identifiers: `agent.id()` and `agent.version()`. A session points back at the agent by passing the pair through `BetaManagedAgentsAgentParams`:

```java
SessionCreateParams.builder()
    .agent(BetaManagedAgentsAgentParams.builder()
        .id(agent.id())
        .version(agent.version())
        .build())
```

The `.agent(...)` method also accepts the plain `agent.id()`. Either way, create the agent once, store its ID and reuse it for every later session. An update that changes the agent produces a new version, and each version is immutable.